**The request succeeded, so my `metadata` object must be valid, right?**

*No error came back from the Claude API, yet `claude-sonnet-5-6` gives me `"metadata": {}` every time with structured outputs. The field is defined like this:*

```json
{ "type": "object", "properties": {}, "additionalProperties": false }
```

A successful request only shows that the schema was accepted. Structured outputs, which hold Claude's JSON to your schema, allow an object whose `properties` is empty or missing altogether. But `additionalProperties` must be `false`, so that object has no permitted keys, and `{}` is the only value `claude-sonnet-5-6` can produce for it. Rewording the prompt won't change that. List the metadata keys under `properties`, or use an array of `key`/`value` items if you can't know them ahead of time. Some schema rules differ on Claude 5.5 and earlier models.